Computer use, the tool that lets Claude operate visual interfaces, has two hosting options on the Claude API. Self-hosted, it is a client-side tool, and the developer runs the environment that Claude acts in. Anthropic-hosted, it is a server-side tool running on Anthropic infrastructure. That flexibility sets it apart from bash, text editor and memory (client-side) and from code execution and web search / fetch (server-side).